**Two of our workers might add `CC-4410` to the same project tag key, one after the other. What does the second one get back?**

It gets the existing entry, unchanged. Adding a value to a tag key's list through the Claude Enterprise Admin API (beta) is safe to repeat. Either worker receives a `project_tag_value` object that shows the value as it stands on the list:

```json
{
  "type": "project_tag_value",
  "project_tag_key_id": "tkey_011CApj74oBi3YEPAowfXi4W",
  "value": "CC-4410",
  "created_at": "2026-12-01T17:15:42Z",
  "archived_at": null
}
```

Here `project_tag_key_id` names the tag key, the reporting category that owns the list. Look at `archived_at` too: a timestamp in that field means the value is archived.